**Telling which scheduled wakeup or task fired**

To work out which scheduled wakeup or task fired, a host on the Claude Agent SDK for TypeScript reads the `command_lifecycle` `started` frame. Version 0.3.307 extended that frame under the capability `lifecycle_wakeup_source_v1`. For a wakeup, the frame gained `scheduled_for`. For wakeups and tasks alike, it gained `wakeup_source`.